**Q: How do I unsubscribe from MCP events when I'm polling or streaming? `events/unsubscribe` wants a URL and I don't have one.**

You don't call it in those modes. In the MCP Events extension (SEP-3415, created 2026-10-05), `events/unsubscribe` is used only for webhook delivery, where the server POSTs events to a registered `delivery.url`.

Poll subscriptions, which use `events/poll`, are implicit: the client unsubscribes by no longer polling. Push subscriptions are scoped to the long-lived `events/stream` request that delivers events as notifications, so the client ends one by closing or cancelling that request.